**Microsoft 365 connector delete tools**

`outlook_trash_thread`, `outlook_batch_delete_messages`, and `outlook_delete_draft` are Microsoft 365 connector tools that an administrator can block in the Claude organization's connector settings. Blocking them closes a gap left by disabling `mail.delete` in the Claude for Outlook manifest. With only the manifest setting, Claude on the web, Claude Desktop, and any Claude for M365 add-in deployed without that setting can still delete mail through the connector.